**Q: Which stop reasons need different treatment once a Claude request opts into Resumable Messages?**

Five of them: `max_tokens`, `tool_use`, `pause_turn`, `refusal`, and `model_context_window_exceeded`. Resumable Messages are a beta feature of the Claude Messages API in which a single turn can span several requests. When a request enables them, handle those five `stop_reason` values with the Resumable Messages procedure, not the standard steps and code samples.

If one codebase sends both kinds of request, branch on whether the feature is enabled. Requests without it keep the usual handling, such as raising `max_tokens` or sending assistant content back after `pause_turn`. Requests with it can also return the beta value `server_timeout`.